Students open a physics lab companion on their Macs in one of two modes. "Analyze" should look things up and run calculations as code, while "Background reading" should only look things up. Both modes share one model object, so both get identical abilities.

With Claude for Foundation Models, the beta Swift package for Apple's Foundation Models framework on the OS 27 betas, server tools (web search, web fetch and code execution, run on Anthropic's infrastructure) attach to `ClaudeLanguageModel`. They aren't set on `LanguageModelSession` because that type is Apple's. Different tool sets per conversation therefore call for several model instances:

```swift
let analyze = ClaudeLanguageModel(
  name: .sonnet5, auth: auth,
  serverTools: [.webSearch(maxUses: 5), .codeExecution]
)
let reading = ClaudeLanguageModel(
  name: .sonnet5, auth: auth,
  serverTools: [.webSearch(maxUses: 5)]
)
```

Each conversation's session is then created with the instance that fits its mode.